Where does a screenshot from a remote Model Context Protocol (MCP) tool end up in a Messages API response? Not necessarily at position zero: with the beta MCP connector, the response may open with `mcp_tool_listing` blocks that describe each server's tools. Under the `mcp-client-2026-11-21` header, go through the blocks until one has the type `mcp_tool_result`, then read its `content`, where the picture is base64 data in an `image` block, perhaps beside a caption:

```json
{
  "type": "mcp_tool_result",
  "tool_use_id": "mcptoolu_014Q35RayjACSWkSj4X2yov1",
  "is_error": false,
  "content": [
    { "type": "text", "text": "Revenue by quarter" },
    {
      "type": "image",
      "source": { "type": "base64", "media_type": "image/png", "data": "..." }
    }
  ]
}
```